GA (generally available) methods for analytics, spend limits and RBAC (role-based access control) were added to the Anthropic TypeScript SDK in version 1.4.0, released on 2026-11-02. Version 1.4.0 also introduced two session error types, named `tool_use_limit_reached_error` and `compaction_limit_reached_error`.